After moving a long contract-drafting chat to server-held conversations, a developer expected prompt caching to come along for free and found that nothing was being cached. Message threads, a beta Claude Messages API feature that lets later requests send only new messages, do not cache anything on their own.

With the SDK thread helper, caching each turn takes one optional setting at creation, the top-level `cache_control`. In Python (`anthropic` 2.2.0 or later), with Claude Opus 5.6:

```python
import anthropic

client = anthropic.Anthropic()

thread = client.beta.messages.thread(
    model="claude-opus-5-6",
    max_tokens=16000,
    cache_control={"type": "ephemeral"},
    system="You help draft contracts.",
)
```

TypeScript (`@anthropic-ai/sdk` 1.2.0 or later) takes `cache_control: { type: "ephemeral" }` in the object passed to `client.beta.messages.thread`. Top-level `cache_control` is a fixed field, meaning its value must match on every request of the thread.